No Admin API key is needed for a Claude Enterprise owner to end a member's sessions, trusted devices and OAuth tokens and clear their push-notification registrations, matching what the beta sign-out endpoint does. The one account an owner can't treat this way is their own, which they handle from their account settings in claude.ai. For other members, the owner opens claude.ai organization settings (https://claude.ai/admin-settings), goes to the Members page and chooses **Sign out everywhere**.